Roofing crews check a job scheduler each morning to see whether it is dry enough to work. The scheduler uses `claude-opus-5-6` on the Claude API with a forecast function, and an exception in that function currently crashes the whole request.

The forecast function is a client tool, so the scheduler's code runs it and should also report its failures. Catch the exception, place its message in the `content` of a `tool_result` block, and add `"is_error": true`:

```json
{
  "role": "user",
  "content": [
    {
      "type": "tool_result",
      "tool_use_id": "toolu_01A09q90qw90lq917835lq9",
      "content": "ConnectionError: the weather service API is not available (HTTP 500)",
      "is_error": true
    }
  ]
}
```

The `tool_use_id` is the `id` of the call being answered. Claude can then try the tool again or tell the crew what happened, for instance that the weather service is unavailable and they should try later. Since a repeat call is possible, cap the retries in the loop.